Nightly shell scripts at a small publishing company call Claude through the Anthropic CLI (`ant`), and some nights they run slowly. Marta, the site reliability engineer, has been wrapping each command in timestamps written to a log file. Her other services already report to an OpenTelemetry collector, and she wants these calls to appear there as well.

Version 1.41.0 of `ant`, released on 2026-10-14, added native OpenTelemetry tracing. The CLI exports spans, the timed records that make up a trace, when either `OTEL_EXPORTER_OTLP_ENDPOINT` or `OTEL_EXPORTER_OTLP_TRACES_ENDPOINT` is set in the environment. If neither variable is set, tracing is off, so upgrading alone sends nothing to her collector. She sets one of them in the scripts' environment:

```bash
export OTEL_EXPORTER_OTLP_ENDPOINT="<collector URL>"
```